A contracts team that finds a wrong position in its commercial-legal plugin setup needs to correct it in only one place. The plugin, part of Anthropic's claude-for-legal repository on GitHub, has each of its skills read a single shared file before acting, and the file itself says: "If something below is wrong, fix it here and it's fixed everywhere." That file is the Commercial Contracts Practice Profile, stored at `~/.claude/plugins/config/claude-for-legal/commercial-legal/CLAUDE.md`. It is meant to be edited by hand, and it is first produced by the skill named cold-start-interview.